`/report`, a slash command of the Accessfy Accessibility Checker – WCAG 2.2 plugin in the Claude marketplace, saves an Accessfy accessibility report. The report can be for a page or for an HTML file. Six output formats are listed for it: HTML, PDF, Excel, SARIF, Markdown and JSON.

```
/report
```